A general counsel at a software company learns that the business will hire its first people abroad, and she wants one organized plan that covers structure, other departments, outside lawyers and open items. The `international-expansion` skill in the employment-legal plugin (the Employment Counsel Plugin) of Anthropic's claude-for-legal GitHub repository is written for that job. It is a reference implementation-planning framework for international hiring, and it covers four things. It frames the decision between an EOR (employer of record, a provider that employs the local hires) and the company's own legal entity. It sets out cross-functional triggers for tax, finance and HR. It produces structured briefing requests for outside counsel. It also keeps a persistent gap tracker. As with everything in the plugin, the output is a draft for attorney review and not a legal conclusion.